**The `browser_state` block in browser toolset results**

`browser_state` is the block that closes every successful result from the beta browser toolset in Anthropic's Python and TypeScript SDKs. The SDK builds it from the state report that your driver (your subclass of `BetaAbstractBrowserToolset20260801`) provides. Error results come without it. More generally, what Claude reads after a call is determined by the value returned from the member, which is the driver method that handled the browser action.